Kenji owns a pet supply business on Amazon and has just connected his seller account to Claude. Two employees have their own secondary access to the account, and he would like them to use the same tool he does.

The Amazon Selling Partner plugin, the beta Claude marketplace plugin that connects Amazon Seller Central to Claude, has a skill called `invite-secondary-users`. Its listing says the skill helps someone invite the secondary users of a Seller Central account to use the Selling Partner plugin.

The listing names three roles that the skill helps: the account owner, an administrator and a permissions manager. Kenji, as owner, is one of them, so he can use `invite-secondary-users` to invite both employees. If he hands the task to someone else, the skill is described for a person who holds the administrator or permissions manager role on that Seller Central account.